To stop new location readings by a widget that Claude built for an iPhone or iPad, switch off location for Claude in iOS Settings. Withdrawing the widget's access to location or to websites that were allowed earlier is done by deleting the widget. Both actions apply to custom widgets in Claude for iOS, a beta feature for Pro, Max, and Ultra subscribers.